The Claude Android app is free, according to Anthropic's announcement of July 16, 2024. Anthropic also stated that the app is accessible with all plans, and it named two of them explicitly: Pro and Team. In Anthropic's words at the time, "The app is free and accessible with all plans, including Pro and Team." Access to the app was therefore not tied to any one plan.